**Privacy settings in Claude.ai consumer products**

The privacy settings of the Claude.ai consumer products, such as Claude Free, Pro and Max, let a user decide whether Anthropic may use their data to improve Claude. That decision is never locked in: the user can always return and update it, granting or withdrawing permission. Withdrawing it does not remove data from models already trained or from training already under way, and conversations flagged by Anthropic's safety classifiers may still be used for trust and safety purposes.